`inferenceSessionLifetimeSec` is a Connection key in the managed configuration of Claude Desktop on 3P, the app's third-party deployment, where it appears as "Sign-in session lifetime". Its value is the number of seconds that the organization's identity provider keeps a sign-in valid. Before that time runs out, the app shows a re-authenticate banner. The key takes an integer of 1 or more and has been available since version 1.14271.0.